**How does a Claude Code cloud session push to my repo? I've been assuming my git credentials get copied into the sandbox.**

They aren't copied in when the environment is Anthropic-hosted. Git credentials and signing keys stay outside the sandbox, which is the isolated VM where the session runs commands and edits files. A proxy handles authentication on the session's behalf, and it uses scoped credentials to do so.

The arrangement differs if your organization routes the session to a self-hosted environment on its own infrastructure. There, your deployment supplies the git credentials.